**Failure results that don't say which package broke**

*Three background test runs, one throws, and my failed `tool_result` only says "RuntimeError". By then I've lost the original input. How do people handle this with Claude async tools?*

Save an identifying input when the call starts, keyed by the same `tool_use_id` as the running work. In a Python loop on the Messages API, a second dict is enough:

```python
packages: dict[str, str] = {}

# when the call starts
packages[tool_use_id] = package
running[tool_use_id] = executor.submit(run_tests, package)

# when its future has finished with an error
package = packages.pop(tool_use_id)
content = f"{package}: {type(error).__name__}: {error}"
```

`running` holds the futures from a `ThreadPoolExecutor`, and `error` comes from `future.exception()`. The saved name then goes in the result whenever the call fails, and also when your loop stops the call.